Inside the code execution container, your tools look like Python functions to Claude's script. A tool named `get_file_info` is called with one dict holding its arguments, the call is awaited, and the JSON that comes back is decoded before any field is read:

```python
path = "/tmp/example.txt"
file_info = json.loads(await get_file_info({"path": path}))
print(file_info["size"])
```

A health check follows the same form, `await check_health({"endpoint": endpoint})`. This calling style belongs to programmatic tool calling on the Claude API, available with code execution version `code_execution_20260120` or later.